**My understanding is that Claude Code acts as an MCP client. If so, where do I configure servers, and what do I do when their tools don't show up?**

That understanding is correct. Claude Code functions as an MCP (Model Context Protocol) client, connecting to MCP servers that extend its capabilities. Anthropic's November 2025 guide to CLAUDE.md files lists three ways to configure those servers: project settings, global configuration, or checked-in `.mcp.json` files. When tools don't appear as expected, the guide points to the `--mcp-debug` flag, which helps troubleshoot connection issues.